**Getting started in the new Claude experience**

In the new Claude experience, which merges Claude Cowork and chat, you start by describing what you need the way you'd brief a colleague. Results improve when the request includes:

- **Desired outcome**, like "a one-page summary" or "a spreadsheet with a tab for each region."
- **Format**, like a Word document, a slide deck, or a message to paste into Slack.
- **Inputs**: the files, links, or apps Claude should work from.

It's rolling out in stages on Pro, Max, and Ultra plans, and is available on Team and Enterprise plans where Chat and Cowork unified is turned on.